A customer-managed key (CMEK), the key in your own key management service that Anthropic encrypts your data with, should be attached in the Claude Console before the workspace serves any traffic. Timing matters because the key doesn't always apply right away. On a workspace that is already serving traffic, it can need up to a day to take effect.